Section 10.7 Clinical Monitoring, as specified by the clinical-trial-protocol skill in Anthropic's anthropics/healthcare repository, opens with a monitoring plan. The plan uses on-site monitoring, central monitoring, or both. It also takes a risk-based approach, which means that monitoring intensity is set by the risk level, following the FDA guidance titled "Oversight of Clinical Investigations — A Risk-Based Approach to Monitoring".